**I fetched a Claude Tag Bundle credential and the `auth` part has a header name but no token. Did the save fail?**

A missing token in this response doesn't point to a failed save. The Get Bundle Credential endpoint of the Claude API's beta Claude Tag organization API returns no secret, so the absence is expected. Anthropic's example response has the same shape:

```json
"auth": {
  "headers": [
    {
      "name": "Authorization"
    }
  ],
  "type": "bearer"
}
```

Here the `auth` object tells you two things: the auth type is `bearer`, and the header is named `Authorization`. It includes no value for that header. The Bundle holds the secret, and Claude Tag adds it to the requests that a session sends to the outside service.